A wedding photographer named Anjali gets texts from dozens of couples, second shooters and venue managers. She would like her studio partner to be able to reach her Claude Code assistant by text, but she does not want every client in her contacts to get the same reach.

The iMessage plugin for Claude Code has built-in access control, which lets the user decide exactly who can reach the assistant. It offers three approaches. Anjali can allowlist specific contacts by phone number or Apple ID. She can use code-based pairing for approval. Or she can restrict access to self-chat only, meaning her conversation with herself. To let only her partner in, she would use the `/imessage:access` command with her partner's number in place of the example number:

```
/imessage:access allow +15551234567
/imessage:access policy allowlist
```

The first line allowlists the contact, and the second sets the access mode to allowlist.